**I assumed that grading Claude's answers always takes a second model call or a person reading them. My prompt only asks for a number, though. Can I get away with something simpler?**

Yes, plain code can grade that. The Claude Cookbook recipe "Building evals" (March 3, 2024) uses an exact-match grader written in Python with a one-line body:

```python
def grade_completion(output, golden_answer):
    return output == golden_answer
```

The "golden answer" is the reference answer that the model's output is compared to. In the recipe's leg-counting eval, the prompt tells Claude to return just the number of legs as an integer and nothing else, and the golden answers are strings such as `"2"`, `"0"` and `"5"`. The function returns `True` only when the two strings are identical. The recipe calls code-based grading super fast and highly reliable, but notes that many evals do not allow for it.